Nearly every chat with a parking garage assistant starts with "is there a free space?" or "what does an hour cost?" Since the developer switched all 90 tools to load on demand, Claude performs a lookup even for those everyday questions.

With the tool search tool on the Claude API, here on `claude-sonnet-5-6`, a tool marked `defer_loading: true` loads only after Claude discovers it through search. A tool without the field enters context immediately and can be called directly. The recommendation is to keep the 3–5 most frequently used tools non-deferred, so he drops the field from those definitions:

```json
{
  "name": "check_spaces",
  "description": "Count free spaces in a garage",
  "input_schema": {
    "type": "object",
    "properties": { "garage": { "type": "string" } },
    "required": ["garage"]
  }
}
```

Rare tools, such as monthly permit changes, stay deferred. The search tool itself is never deferred.